Your own tools or a matching script from your Anthropic account team can do the comparison that shows which customers ("end customers") appear on Anthropic's zero data retention (ZDR) eligibility list. Run it on your systems; Anthropic doesn't receive the names for this check. Supply each customer's legal name and primary domain, disregarding personal email domains like `gmail.com`, and log the result with the date and list version ID. Parse the CSV past its header row, split domains on semicolons, and expect companies without any. Its two columns are `legal_name` and `domains`.